As long as Anthropic stores a workspace's Sealed Safety Data, its encrypted prompts, responses, and model reasoning, the workspace has neither Zero Data Retention (ZDR) nor Enterprise Frontier Safeguards (EFS, in beta). An EFS-eligible workspace in that position still has options. It can encrypt with a customer-managed key (CMEK), and it can switch off Anthropic Human Review if it is on Claude Platform (the Claude API, set up in the Claude Console). This set of features on Anthropic-managed storage is Enterprise Data Controls.